The prefix check is one item in a code-based cost profile of a Claude API application, a profile built by reading request-building code. The prefix here means the system prompt and the tool schemas. The check asks two things: how large those parts are, and whether anything dynamic is interpolated into them. Timestamps and request IDs are the typical dynamic values to search for.